**Leaving a worktree: keep it or delete it**

Deleting a git worktree that still holds uncommitted files or unmerged commits requires `discard_changes: true` alongside `action: "remove"`:

```json
{ "action": "remove", "discard_changes": true }
```

Removal deletes the branch as well as the worktree. To preserve both on disk, the action is `"keep"`. These inputs belong to the `ExitWorktree` tool of the Claude Agent SDK for TypeScript, which takes the session out of the worktree and back to the original working directory. The `action` field is mandatory.